A graphic designer lays out an adviser's fact sheet with the before-fee return in large type, the after-fee return in a footnote, and a caption saying regulators checked the math. Both choices conflict with the performance advertising items in the SEC compliance checklist of Anthropic's Claude for Financial Advisors plugin, a snapshot of the rules as of July 2026. Wherever gross performance (before fees) appears, net performance (after fees) must be shown with at least equal prominence, for the same time period and using the same methodology. The checklist also bars any statement or implication that the SEC has approved or reviewed a performance calculation. To fix the sheet, the designer gives the net figure at least the same visual weight as the gross figure, the adviser confirms that period and method match, and the caption is removed.